**Three checks when a Zoom Meeting SDK React Native app misbehaves**

The React Native package for the Zoom Meeting SDK, `@zoom/meetingsdk-react-native`, wraps Zoom's native Meeting SDKs. The partner-built Zoom plugin for Claude (in the anthropics/knowledge-work-plugins repository) gives three reasons in its architecture notes why this wrapping matters, and each one can be turned into a question to ask during debugging.

**Did the wrapper change?** If JavaScript calls stopped working after a package update, compare their signatures with what the updated wrapper expects. The plugin's warning reads: "Wrapper updates can change JS signatures while native SDK versions evolve independently." The wrapper version and the native SDK version are separate things to note.

**Does the option apply to this platform?** Some options are platform-specific. The two that the notes name are `logSize`, an Android option, and `bundleResPath`, an iOS option. A developer who is looking at `logSize` while testing an iOS build, or at `bundleResPath` while testing an Android build, is looking at an option meant for the other platform.

**Which platform produced the error number?** Numeric error codes that come from the native side must be interpreted using the platform's documentation. Establish first whether the code appeared on iOS or on Android, then look it up in the docs for that platform.